**Channel and workspace create types for Claude Tag Bundle Targets**

Two kinds of Slack destination can have a Claude Tag Bundle attached, channels and workspaces, and each attachment is called a Bundle Target. The beta Bundle Targets API on the Claude platform has a create type named for each kind: `BetaClaudeTagSlackChannelBundleTargetCreate` and `BetaClaudeTagSlackWorkspaceBundleTargetCreate`. One union covers either of them, and its name is `BetaClaudeTagBundleTargetCreate`:

```
BetaClaudeTagBundleTargetCreate = BetaClaudeTagSlackChannelBundleTargetCreate or BetaClaudeTagSlackWorkspaceBundleTargetCreate
```